The **Chats** step is step 1 of the **Import from Claude** wizard in Claude Desktop on third-party (3P), the mode in which the app works with an organization's own inference provider. It brings a copy of claude.ai chats and projects into the app, and it offers two routes. The recommended route is to sign in to claude.ai from the wizard. The other is to download an export from claude.ai and choose that file. The file route is turned off when an administrator has set `allowedOrganizationUuids` under `claudeAiImport`, and on Team or Enterprise workspaces both routes need member data export enabled.